# Files versus variables: two kinds of memory in the code execution sandbox

The code execution tool on the Claude API runs Claude's commands in a container, an isolated environment with Python pre-installed. Understanding what survives from one request to the next starts with how Python runs there. Claude writes a program using the file operations sub-tool and then executes it with a Bash command.

The first question is whether two requests share a container at all. The default is that they don't: every request begins in a fresh one. Sharing happens only when the developer takes the container ID from an earlier response and sends it with the new request, a practice called container reuse.

The second question concerns the Python interpreter's own state, such as a variable bound to a parsed dataset. That state persists across requests only when three conditions hold together:

1. The tool version is `code_execution_20260120` or later.
2. Programmatic tool calling is in use, the feature in which code running in the sandbox calls the request's other tools.
3. The requests reuse the same container.

| Setup | Same container? | Python variables persist? |
|---|---|---|
| Any version, no container ID passed | No | No |
| `code_execution_20250825`, ID passed | Yes | No |
| `code_execution_20260120` or later with programmatic tool calling, ID passed | Yes | Yes, except on Claude Haiku 4.5 |

Claude Haiku 4.5 accepts the `code_execution_20260120` and `code_execution_20260521` tool types, but programmatic tool calling and the state persistence that depends on it aren't available on that model. Both versions behave like `code_execution_20250825` there.